# Timeline of One Zoom Video SDK Command, from Worker Thread to Receiver

This sequence follows a single custom message through the Zoom Video SDK command channel on Linux, as implemented by the `CommandHandler` class in the Zoom plugin of Anthropic's knowledge-work-plugins repository. The message starts on a background thread.

1. **The worker thread hands off the text.** It calls `SendToAllFromBackground(command)`. That method creates a `SendCmdContext` struct on the heap with two members, the `IZoomVideoSDK*` and the command as a `std::string`.

2. **The work is queued.** GLib's `g_idle_add()` places a callback on the GLib main loop, which is how SDK calls are scheduled from a background thread:

```cpp
auto* ctx = new SendCmdContext{m_sdk, command};
g_idle_add(sendCommandOnMainThread, ctx);
```

3. **The main thread runs the callback.** `sendCommandOnMainThread` obtains the channel with `ctx->sdk->getCmdChannel()`.

4. **The command goes out.** If the channel is not null, the callback calls `ch->sendCommand(nullptr, ctx->cmd.c_str())`. The `nullptr` makes it a broadcast to all participants; the form `sendCommand(user, msg)` would address one user instead.

5. **The callback cleans up.** It runs `delete ctx` and returns `G_SOURCE_REMOVE`, so GLib treats it as a one-shot job and does not call it again.

6. **Receivers are notified.** A receiving application gets the message through its `onCommandReceived(sender, command)` callback.

7. **Someone joins afterward.** That participant gets nothing from this broadcast. The command channel does not persist commands, so earlier ones are never delivered to late joiners.